A studio manager wonders why one colleague gets professional results from AI video tools while the rest of the team, with the same models, does not. Anthony Maggio, Chief Product Officer at Runway, put the shift this way: "Media models improved so much that the hard part stopped being 'can the model make this shot' and became 'can anyone direct ten models to make one coherent piece.'" Before Runway Agent, Runway's product that uses Claude as its reasoning layer, professional results depended on knowing which media model suited each shot, how to prompt each one and how to hold continuity across all of them. Anthropic's case study on Runway says that knowledge lived with a few creative experts, which left a wide gap between their output and everyone else's.